On his first week at a logistics company, Raj has to understand a service nobody has documented. He has just added its repository to Claude through the GitHub integration, which lets Claude read a repository's files, and he isn't sure what to ask first.

A good test is a question whose answer depends on the code he added. Two examples:

* "Explain how request authentication works in this repository"
* "Where is the retry logic, and what happens when it gives up?"

Claude answers these from the file names and file contents it can read. Raj should avoid questions that rely on commit history, pull requests, issues, or repository metadata, because the GitHub integration doesn't give Claude any of those.